A game studio's DevOps lead decided at the last minute that the S3 bucket should match the studio's naming scheme, so she typed a different bucket name into the deploy command copied from the Claude Console. The connection test now fails, and its first message begins "Anthropic could not assume the verify role".

The command came from the **Connect storage** dialog for customer-owned storage in Enterprise Frontier Safeguards (EFS, in beta), and it is meant to be run exactly as shown so that the external ID and role names come out right. The remedy depends on which value was edited. A changed organization ID is usually fixed by running the command again, and a changed `RoleDigest` means inspecting the CloudFormation stack. For a changed bucket name, the step is to tell the studio's Anthropic account team.